After a round of app updates at an insurance software vendor, Mei-Ling noticed that Claude's actions were being reviewed by a different model than the one she had configured. No warning had appeared.

The likely cause is `CLAUDE_CODE_AUTO_MODE_MODEL`, Claude Code's environment variable for the Auto mode classifier model. When it is set in Claude Code managed settings on a device running Claude Desktop on 3P, tasks and local Code sessions use its value in place of `autoModeClassifierModel`. Versions before Claude Desktop 5.11492.5 ignore the managed value, so a mismatch stays hidden until a device updates to 5.11492.5 or later and switches to the managed value without warning. Mei-Ling should check the managed settings on her devices and put the same model ID in both places.